A pull request written for each incoming issue counts as a deliverable; a brief response to a question does not. Claude Managed Agents (beta) guidance treats the two differently even when both arrive as part of a stream of requests. Replies and short answers stay with plain `user.message`. The request that yields its own deliverable is given an outcome in its session, meaning a goal graded against a rubric and set through `user.define_outcome`.